An end-to-end test at a 3D-printing marketplace counts notifications about the setups its agents run in. It saves a setup with no edits, archives it twice, then deletes it, and expects four notifications. Only two arrive.

The count of two is correct for environment webhooks in Claude Managed Agents (beta, header `managed-agents-2026-04-01`). `environment.updated` requires at least one changed field, so the no-op save emits nothing. The first archive emits `environment.archived`, and re-archiving an already-archived environment emits nothing. The delete emits `environment.deleted`, which fires even when the environment was already archived. No object remains after that event, so the test should not try to fetch one.

A planned follow-up test that waits for notifications about the environment's work items would hang, because work items emit no webhook events. The other environment event, `environment.created`, fires when an environment is created.